Recording whether a Model Context Protocol (MCP) requirement is tested takes one YAML row. When a conformance check exists, the row pairs its name with the requirement wording; when none does, the row gives the wording and an exclusion reason, and may add a link to an issue.

```yaml
requirements:
  - check: sep-1234-foo-present
    text: "MUST include `foo` in the response"
  - text: "MUST be rendered in a monospace font"
    excluded: "Client rendering; not observable at the protocol level"
```

These rows sit in the `requirements` list, next to the top-level `sep` (proposal number) and `spec_url` keys, in the `sep-NNNN.yaml` traceability file specified by SEP-2484, created 2026-03-27.